A solo developer's property-tour app shows the same blank failure screen whatever goes wrong when a buyer tries to enter a call. He wants each kind of failure to get its own response.

The partner-built Zoom plugin's example error handler for the Zoom Video SDK for Web wraps `client.join()` in try/catch and inspects the text of `error.reason`. If it includes 'signature', the app regenerates the signature and retries. If it includes 'Session', the app shows "Waiting for host..." and polls. If it includes 'Permission', the app guides the user to enable permissions. The error is logged in every case.

```javascript
try {
  await client.join(topic, signature, userName, password);
} catch (error) {
  if (error.reason?.includes('signature')) {
    // Regenerate signature and retry
  } else if (error.reason?.includes('Session')) {
    // Show "Waiting for host..." and poll
  } else if (error.reason?.includes('Permission')) {
    // Guide user to enable permissions
  }
  console.error('Join failed:', error);
}
```